**First week with Claude Managed Agents. When I fetch a session, which fields should I expect back?**

A session is a running instance of an agent inside an environment, the template that configures its container. The key fields are:

- `type` (always `"session"`), `id` and a human-readable `title`
- `status`: `idle`, `running`, `rescheduling` or `terminated`
- `created_at`, `updated_at` and the nullable `archived_at`, all ISO 8601 timestamps
- `environment_id` and `agent`, the agent configuration
- `resources`: attached files, repos and memory stores
- `metadata`: your own key-value pairs
- `usage` for cumulative usage and `stats` for timing statistics
- `budget`: the spend cap, when one was set at creation

To view one from the shell with the `ant` CLI:

```sh
ant beta:sessions retrieve --session-id "$SID"
```